**Limited engineering time: build a crop tool or pay for `max` effort? Our app has Claude Sonnet 5.5 pulling numbers off dense charts.**

Build the tool. For charts, giving Claude Sonnet 5.5 a way to crop, zoom, or run code on the image improves accuracy more than raising effort, the setting that controls how much it thinks. In testing, the model with these tools at `high` effort read charts more accurately than it did without tools at `max` effort, and the tool-equipped setup ran at a fraction of the cost. That result was for charts. On technical drawings, the tools help only from `high` effort up. The [crop tool recipe](https://platform.claude.com/cookbook/multimodal-crop-tool) gives you a working tool definition to start from.